**Three user roles in the law-student plugin, compared**

During setup, the cold-start-interview skill of the law-student plugin (part of Anthropic's claude-for-legal repository) asks which of three roles describes the user. The answer feeds the framing of every skill in the plugin.

| Role | Who it covers | What Claude is told to say once |
|---|---|---|
| 1. Law student | Currently enrolled 1L, 2L, 3L or LLM | Honor-code and client-facts reminders |
| 2. Recent grad studying for the bar | Graduated and preparing for a bar exam | The same two reminders |
| 3. Someone else | Learning legal material for a non-academic reason: self-study, career change, adjacent-field work | Two notes on how outputs are framed |

Roles 1 and 2 differ in their starting point. Students get study planning first, while bar-prep users go straight into drilling.

Both hear the same pair of reminders. The first is to check the school's honor code and the professor's AI policy before using the plugin on any graded work. According to the skill, most schools accept study tools but often restrict or prohibit help with exams and graded papers, and the plugin is meant for drilling, outlining, IRAC practice and exam forecasting, not for work that gets turned in. The second reminder is to keep real client facts out. A study question from a clinic, externship or summer job that touches a real matter counts as supervised practice, which belongs in the approved workflow or with the supervising attorney.

Role 3 loses no features: drilling, outlines, writing practice and exam forecasts are all open. Claude presents outputs as study material and not as legal advice, on the reasoning that learning doctrine differs from applying it to one's own situation, and it pauses if the user appears to have moved from study into a real matter.